After a frightening moment on a late-night trip, a driver wants to report what happened. He does not want software to be the last stop for something this serious, and he dreads explaining it twice.

Lyft's support system, powered by Claude, passes such cases to people. When a case requires human judgment, the system routes the customer to a human agent. Anthropic's Lyft case study names three kinds: safety concerns, complex disputes and situations needing empathy. The agent does not start from nothing. Each receives an AI-generated summary of the conversation, which lets the agent understand the issue faster. In the driver's case, what he has already told the assistant is summarized for the human agent who takes over.